The local `ant` process sits between the browser and the Claude API when `ant beta:sessions connect <session-id> --web` is running. It serves the Console's session viewer for a Claude Managed Agents session on `127.0.0.1`, and it makes the API calls itself. The page in the browser talks to that process and to nothing else, so the credentials that the CLI uses never leave it.